Every week a logistics company hires some staff and loses others. Daniel, its systems administrator, wants a script that adds newcomers to Zoom, corrects their details when they change, and removes leavers.

The Zoom Users API covers this with five core operations, listed in the Users API reference of the Zoom plugin in Anthropic's knowledge-work-plugins repository. Paths are relative to the base URL `https://api.zoom.us/v2`, and each operation has an operation ID, a short name that identifies it:

```
GET    /users            users        list users
POST   /users            userCreate   create users
GET    /users/{userId}   user         get a user
PATCH  /users/{userId}   userUpdate   update a user
DELETE /users/{userId}   userDelete   delete a user
```

Daniel's script would send POST `/users` for new hires, PATCH with the person's `userId` for changes, and DELETE on the same path for departures. GET `/users` shows who currently exists.